Several researchers in Sofia's lab have asked to be allowed to spend more on Claude. As operations manager, she wants to see the newest asks first, open each one, and say yes or no from her own admin tool.

The Claude Platform Organization API calls these spend limit increase requests. One endpoint lists them, most recent first, and another retrieves a single request by its ID:

```
GET /v1/organizations/spend_limit_increase_requests
GET /v1/organizations/spend_limit_increase_requests/{spend_limit_increase_request_id}
```

To decide on a pending request, Sofia's tool sends a `POST` to that request's path with `/approve` or `/deny` appended:

```
POST /v1/organizations/spend_limit_increase_requests/{spend_limit_increase_request_id}/approve
POST /v1/organizations/spend_limit_increase_requests/{spend_limit_increase_request_id}/deny
```

Approving and denying both act on a request that is pending.